A legal request can reach a company's legal team through Slack, through Teams, by email, or from any other place where the business does its work. Whichever route it takes, the team should begin with full context and not have to start from scratch. That is the claim Sandstone makes for its legal department system in the connector listing it has on the Claude marketplace.